`infrastructure/lib/claude-code-stack.ts`, the CDK stack file in Anthropic's archived riv2025-long-horizon-coding-agent-demo, needs a broader Bedrock permission according to LEARNINGS.md, because the existing `anthropic.*` pattern misses cross-region inference profiles. The proposed IAM statement allows two actions, `bedrock:InvokeModel` and `bedrock:InvokeModelWithResponseStream`, on four resource patterns, three for foundation models and one for inference profiles in the account given by `this.account`:

```typescript
new iam.PolicyStatement({
  effect: iam.Effect.ALLOW,
  actions: ['bedrock:InvokeModel', 'bedrock:InvokeModelWithResponseStream'],
  resources: [
    `arn:aws:bedrock:*::foundation-model/us.anthropic.*`,
    `arn:aws:bedrock:*::foundation-model/anthropic.*`,
    `arn:aws:bedrock:*:${this.account}:inference-profile/*`,
    `arn:aws:bedrock:*::foundation-model/*`,
  ],
})
```